Two departments at a retailer have merged. An IT technician must inspect one staff group in Zoom's workforce tools, change it, and remove a second group that is no longer needed.

In the Zoom Workforce Management API, a single organizational group is handled at a path that ends with its identifier. The Zoom plugin's reference in Anthropic's knowledge-work-plugins repository lists three methods for that path:

```
GET /workforce-management/organizational-groups/{organizationalGroupId}
PATCH /workforce-management/organizational-groups/{organizationalGroupId}
DELETE /workforce-management/organizational-groups/{organizationalGroupId}
```

GET retrieves the group, under the operation ID `getOrganizationalGroup`. PATCH updates it, under `updateOrganizationalGroup`, and DELETE deletes it, under `deleteOrganizationalGroup`. Since the path template is identical in all three, the method selects the action. The technician substitutes the first group's `organizationalGroupId` for the GET and PATCH calls, and the second group's for the DELETE call.